**Is "permission denied" only a concern for edits?**

*My assumption: with Claude's text editor tool, access problems can only show up on `str_replace` or `insert`, so that's the only place I catch them. Correct?*

That's too narrow. Permission issues can block `str_replace_based_edit_tool` from creating, reading or modifying files, so your `create` and `view` handling needs the same care. Whichever operation is refused, send Claude an appropriate error message in a `tool_result` flagged as an error. For a blocked write, an example looks like this:

```json
{
  "role": "user",
  "content": [
    {
      "type": "tool_result",
      "tool_use_id": "toolu_01A09q90qw90lq917835lq9",
      "content": "Error: Permission denied. Cannot write to file.",
      "is_error": true
    }
  ]
}
```

"Error: Permission denied. Cannot write to file." is sample wording, and `"is_error": true` is what marks the result as a failure.